Someone building a request to download an artifact version's text from the Claude API's Compliance API has two listed headers to consider. One is a string that is not marked optional, and the other is an optional string. The first is `anthropic-version`, given the value `2026-10-21` in Anthropic's example call. The optional one is `x-api-key`. These are the headers defined for Download artifact content, `GET /v1/compliance/apps/artifacts/{artifact_version_id}/content`.